**Q: Can I see skill usage per person instead of one org-wide row per skill?**

Yes. Add `group_by[]` to the Claude API's Get Skill Usage endpoint, which is available on a Claude Enterprise plan with a `read:analytics` key:

```http
GET /v1/organizations/analytics/skills?date=2026-03-10&group_by[]=user_id
```

Three dimensions are supported: `user_id` for each member, `rbac_group_id` for each RBAC (role-based access control) group, and `product` for each product surface. An unsupported dimension returns a 400, and the parameter takes at most 100 entries. Each grouped row carries the values of the dimensions you requested as additional fields. Pagination works as it does for ungrouped responses: follow the `next_page` cursor to get further rows.